**Single-company investment memo workflow in Claude**

The single-company investment memo workflow is a way to use Claude to evaluate a potential equity investment. It works from publicly available data retrieved through Claude's integrations, which must be enabled, and it produces a concise memo suitable for investment committee review or initial screening documentation. Microsoft serves as the example target in Claude Academy's tutorial, but the approach applies to any public company with sufficient data coverage.